The **Replace your own CA** steps move a Claude Enterprise MCP tunnel off a certificate authority (CA) and key that you supplied, in this sequence:

1. Record the old CA's fingerprint.
2. Create the new CA.
3. Add it to the tunnel with an Owner.
4. Issue a server certificate from it.
5. Check that certificate, then restart or reload the proxy.
6. Move the new `ca.key` to your secrets manager.
7. Test the tunnel with a tool call.
8. Have an Owner revoke the old CA.

On Helm, deleting the old CA's Secret follows.